**Q: I run my Claude Code self-hosted runner as a systemd service and never configured a task limit. So it's unlimited, right?**

It isn't. With no `TasksMax` on the unit, systemd falls back to `DefaultTasksMax`, and that defaults to 15% of whichever is lowest among `kernel.pid_max`, `kernel.threads-max`, and the root cgroup's `pids.max`. (`pids.max` is the file holding a cgroup's process limit.) To choose the value yourself, set `TasksMax` on the runner's unit. The limit covers that one unit, and it counts both processes and threads. When the sessions under it reach the limit, new processes and threads are refused, and commands, builds, and tests can fail. Self-hosted environments for Claude Code are in public beta on Team and Enterprise plans.